The author of a newsletter-drafting tool removed every remote script from his eval page, yet he wonders about the model's drafts, some of which reference images on outside hosts. Searching each draft for web addresses by hand feels unreliable.

Custom pages for a Claude hillclimb or eval, built beyond `report.html`, handle this with a `Content-Security-Policy` meta tag, so that nothing embedded can load anything from the network either. The policy string is exact:

```html
<meta http-equiv="Content-Security-Policy"
      content="default-src 'none'; script-src 'unsafe-inline'; style-src 'unsafe-inline'; img-src data:">
```

It denies everything by default, then permits inline scripts, inline styles and `data:` images. Under this policy, his own images, such as a score chart, are inlined as `data:` URIs. The page opens from `file://` and the eval data stays on the machine.